Role and seat tier are two attributes of a Claude for Government user, and they control different things. The role decides what the user can manage. The seat tier decides which models the user can use and how much. A user who has no seat tier is still able to sign in and see their account, but cannot send messages to Claude.